**Q: My ESM TypeScript script finds `./sample.png` for a Claude API call when I launch it from its own folder, but not from the repo root. Why?**

A bare relative path resolves against the current working directory, the place you launched the command from, rather than the script's location. So `fs.readFileSync("./sample.png")` looks in the repo root when you run it there.

To anchor the path to the script itself, compute its directory from `import.meta.url`:

```typescript
const here = path.dirname(fileURLToPath(import.meta.url));
const imageData = fs.readFileSync(path.join(here, "sample.png")).toString("base64");
```

Keep the bare path for files relative to the working directory, and use `here` for files beside the script. Avoid `__dirname`, which is undefined in ES modules and throws a `ReferenceError` at runtime.